**Q: With curl I kept my Claude API payloads in JSON files. After moving to the `ant` CLI, do I have to rewrite each one as flags?**

No. Anthropic's `ant` CLI accepts flags, but it can also read a complete request body from stdin, in JSON or YAML. Three ways of supplying it are reliable: a `< file` redirect, a heredoc, or a here-string, which bash and zsh support.

```sh
ant beta:agents create < researcher.json
ant beta:agents create <<<"$body"
```

All three work because the data is ready when `ant` starts. Output from a command that is still running, as in `cmd | ant ...` or `ant ... < <(cmd)`, lacks that guarantee: `ant` checks stdin once, waits at most 10 ms, and skips it if nothing has arrived. The `beta:agents` commands manage Managed Agents, a beta resource.